**agents-md mod: running its tests**

The agents-md mod, the Claude Code plugin that loads `AGENTS.md` files as project instructions, has its tests run with this command:

```
claude plugin test mods/agents-md
```

Its test file, `tests/register.test.ts`, covers the default mode of the `instructionFiles` option, `claude-md-or-agents-md`. In that mode a project with no instruction files of its own gets its `AGENTS.md` files instead.